**Decision guide: which frameworks may apply to a life sciences AI system?**

Anthropic's Enterprise AI Transformation Guide for Life Sciences describes the governance frameworks most likely to apply to life sciences organizations. The four questions below follow its descriptions of when each one comes into play.

**Does the software support regulated development or manufacturing?**
If so, it must meet Good Practice (GxP) expectations and, for electronic records and signatures, 21 CFR Part 11. One thing to build in from the start is change control, so that every modification is documented and reviewed before it reaches a regulated environment.

**Does the AI meet the definition of a medical device?**
That definition includes software as a medical device (SaMD). AI that meets it requires FDA clearance or approval before it is deployed. If the organization's first applications don't qualify, the guide still advises planning governance with future FDA oversight in mind.

**Does the organization operate in Europe or serve European patients?**
Either condition brings the EU AI Act into view. The Act classifies certain life sciences AI systems as "high-risk." For those systems, the guide lists extensive requirements: risk management systems, data governance, technical documentation, human oversight, and robustness, accuracy and cybersecurity.

**Does the AI touch patient data in clinical trials or real-world evidence?**
In that case privacy frameworks may apply. The guide names GDPR in Europe and HIPAA in the United States among them.

The guide words these conditions with different strengths. FDA clearance or approval is stated as a requirement for qualifying devices, the high-risk classification covers "certain" systems, and the privacy frameworks "may apply."